**`match outcome.type` over streamed batch results**

`match outcome.type:` is the branching step in the Python pattern for handling results from Claude's Message Batches API. The loop runs over `client.messages.batches.results(batch_id)`, which streams the results file in memory-efficient chunks and delivers one result at a time. Each iteration sets `outcome = result.result`, branches on its type, and uses `result.custom_id` to identify the request.

```python
import anthropic

client = anthropic.Anthropic()
batch_id = "msgbatch_01HkcTjaV5uDC8jWR4ZsDV8d"

for result in client.messages.batches.results(batch_id):
    outcome = result.result
    match outcome.type:
        case "succeeded":
            print(f"Success! {result.custom_id}")
        case "errored":
            print(f"Error {result.custom_id}")
        case "expired":
            print(f"Request expired {result.custom_id}")
```